The Claude Academy use cases page (academy.claude.com/use-cases) sorts its examples under three headings. The first is Claude.ai, the second is Claude Cowork, and the third is "More ways to use Claude". Use cases for Claude in Chrome, such as "Clean up promotional emails" and "Log sales calls to your CRM", appear under that third heading.